**Checking the underlying package after a rejected MCP Registry publish**

An MCP server released through GitHub Actions is published in two places: its package goes to a package registry like npm or PyPI, and the server then goes to the MCP Registry (currently in preview). When the second step runs into a problem with the package, look at whether the package actually reached npm, PyPI or whichever package registry it uses, and whether it carries the necessary verification information. Both checks belong to one error message, "Package validation failed". For an npm package in the example workflow, the step to review is the one that runs `npm publish`.